Anthropic's computer use reference implementation includes three side utilities for debugging: a trajectory viewer, a tool debug panel, and a localization playground. According to Anthropic's May 13, 2026 guide to computer and browser use with Claude, they are worth reaching for, before adding logging, when it is unclear whether a problem lies in the harness, the screenshots, or the model. None is required to build a working integration. They are aids for when the default loop of logging, re-running and reading transcripts isn't fast enough.